**A connected source that adds nothing to the 1099 list**

Some connected tools contain no contractor payments at all, and in that case the 1099 package says so openly. Square is the example: its payouts land in the business owner's own bank, while contractor pay lives in Square Payroll, a product the Square connector cannot reach. No payments to outside parties are therefore available through it. Anthropic's `tax-season-organizer` skill, from the small-business plugin, directs Claude to list Square as contributing nothing to 1099 preparation and not to omit it without comment.